**Lecture notes: chunking as the middle stage of Claude citations**

The Claude API's citations feature links claims in an answer to locations in documents that the developer supplied. The work falls into three stages. The developer first sends PDF, plain text or custom content documents with citations enabled. The API then processes those documents by chunking them. Finally, Claude replies with citations that reference specific places in the documents. These notes concentrate on the second stage.

A chunk is the smallest piece of a document that a citation can cover. Chunk size sets a floor and not a ceiling: when chunks are sentences, a citation can be a single sentence, or several consecutive sentences chained together to span a paragraph or a longer passage.

Consider a field guide to birds supplied as a PDF. The API extracts its text and breaks that text into sentences. A claim about a heron's diet might rest on one sentence, while a claim about migration might rest on a run of four. In both cases the citation reports a page number range in which the first page is page 1. The guide's illustrations are out of reach, since images in a PDF cannot be cited.

Sentence splitting is the default for PDFs and for plain text, and it needs no configuration. Some material does not divide naturally into sentences. A bulleted packing list or a transcript of recorded bird-walk commentary is better sent as a custom content document, in which the developer supplies a list of content blocks. The API uses those blocks as given and chunks them no further, so the developer decides how fine the citations can be.